# Code review: monthly report requests to List User Activity

A pull request builds a usage report from the Claude API's beta organization analytics endpoint `GET /v1/organizations/analytics/users`. It sends the first request once for each day of March and adds the values per user, then sends the second for a project table:

```http
GET /v1/organizations/analytics/users?date=2026-03-01&order=desc
GET /v1/organizations/analytics/users?date=2026-03-01&filter[]=project_id:{project_id}
```

**Access.** The endpoint serves organizations on a Claude Enterprise plan, and the API key needs the `read:analytics` scope. Please state both in the setup instructions.

**`order=desc` does not rank by activity.** Without `order_by`, the direction applies to the default sort field, so this returns email addresses in reverse. For a top-N list, name a metric in `order_by`. The direction then defaults to `desc`, whereas the endpoint's own sort column defaults to `asc`.

**Only the first page is read.** `limit` defaults to 100 and can go up to 1000. Pass each response's `next_page` back as `page`, treating it as an opaque cursor.

**Summing daily distinct counts can double-count.** A field like `cowork_metrics.distinct_connectors_used_count` may count the same connector on many days. Replace the daily loop with `starting_date=2026-03-01&ending_date=2026-04-01`. In that rollup mode the API sums addable counters itself, and where summing could double-count, a distinct field is recomputed exactly, approximated (typical error under 2%) or null. Creation-event counts are an exact per-day sum. Handle nulls.

**The project table reads only `chat_metrics`.** With a `project_id` filter, any day on which a member sent a chat message in Chat and Cowork unified has all of that member's project activity counted in `chat_cowork_unified_metrics.chat` instead. The table needs both objects or it will undercount.